**Legacy ZDR and customer-managed keys**

*Q: I've run Claude Platform workspaces for a while. If I attach a customer-managed key to one now, can I move that workspace to Legacy ZDR later?*

No. On Claude Platform, once a workspace has a customer-managed key (CMEK) attached, switching it to the **Legacy ZDR** setting is not possible. You can't get around this by removing the key first, since attaching a key from AWS KMS, Google Cloud KMS, or Azure Key Vault is permanent and the key can't be detached. Decide whether the workspace might need **Legacy ZDR** before an Organization Admin selects a key under **Encryption key** on the Data retention page of the Claude Console.